Passing a whole block through is the default that the anthropic-sdk-typescript CLAUDE.md file sets for handling content blocks in a Claude API stream. It follows from the fact that not every block has deltas and that new block types continue to appear. Compaction comes as a placeholder followed by a single delta. Server-tool and MCP tool results, along with `redacted_thinking`, are already complete in `content_block_start`.